A university student named Kofi is writing his first Claude Code settings file. He assumes that approving, prompting and blocking each need a different notation, and he isn't sure how to name one command family versus a whole tool.

There is a single notation. The `allow`, `ask` and `deny` arrays under `permissions` all hold rules shaped as `Tool` or `Tool(specifier)`, where the part in parentheses narrows the match.

| Rule | Matches |
| :- | :- |
| `Bash` | every Bash command |
| `Bash(npm run *)` | commands that start with `npm run` |
| `Read(./.env)` | reads of the `.env` file |
| `WebFetch(domain:example.com)` | fetch requests to example.com |

The array a rule sits in determines the outcome. Kofi puts the `npm run` rule under `allow` and the `.env` rule under `deny`:

```json
{
  "permissions": {
    "allow": ["Bash(npm run *)"],
    "deny": ["Read(./.env)"]
  }
}
```